**Supporting only some browser actions (Anthropic Python SDK)**

A browser backend does not have to support every action in the browser toolset. Whatever member your driver does not override reaches the API as `enabled: false`. For a member you do implement, read the docstring of its input type, named `BetaBrowser<Member>Input`, because it defines the contract; the parsed object arrives as `input`. A click method on the driver looks like this, with `self.backend` being your own browser connection:

```py
def left_click(self, context: BetaToolsetCallContext, input: BetaBrowserLeftClickInput) -> None:
    self.backend.click(input.target, input.tab_id)
```

Such methods belong in a subclass of `BetaAbstractBrowserToolset20260801`, whose constructor passes options along with `super().__init__(**options)`.